`ant beta:environments:work stats` is the CLI command that reports on the work queue of a Claude Managed Agents self-hosted environment. Its equivalents are `client.beta.environments.work.stats(environment_id)` in the SDK and `GET /v1/environments/{id}/work/stats` over REST, and all three return this shape:

```
{type:"work_queue_stats", depth, pending, oldest_queued_at, workers_polling}
```

As a control-plane call it uses `x-api-key`, not the environment key, with the `managed-agents-2026-04-01` beta header. Run it away from the worker host, so that agent tool calls can't reach the organization-scoped key.